Kwame is wiring up an internal admin dashboard and wants a panel that shows which workspaces sit on a given telemetry destination's list. He has several identifiers in his notes and isn't sure which one belongs in the URL.

The Claude API's List Telemetry Destination Workspaces endpoint, in the beta organization API, takes one path parameter, `destination_id`. It is a string holding the ID of the telemetry destination, which has the form `tdst_...`. It goes between `telemetry_destinations/` and `/workspaces`:

```bash
curl https://api.anthropic.com/v1/organizations/telemetry_destinations/$DESTINATION_ID/workspaces \
    -H 'anthropic-version: 2026-10-21' \
    -H "Authorization: Bearer $ANTHROPIC_API_KEY"
```

Kwame picks the value from his notes that starts with `tdst_` and stores it in `DESTINATION_ID`. Workspace IDs are not what goes in the path; they come back in the response as `workspace_id`.